Naming a Sonnet model as an advisor or a fallback is something to fix when Messages API code moves from Claude Sonnet 5.6 to Claude Opus 5.6. With Claude Opus 5.6, the API rejects Sonnet models as advisors for the advisor tool (beta). The data retention requirement needs a check too. Thinking and tool choice settings can stay, `medium` is the default effort on each model, and input and output are priced higher on the Opus model.